To see both how an example agent is assembled and how a request is expected to move through it, a reader of Anthropic's claude-cookbooks repository can open `claude_agent_sdk/chief_of_staff_agent/flow_diagram.md`. Two Mermaid diagrams fill that file. A top-down component graph (`graph TD`) lays out the parts and their connections, and a sequence diagram traces the expected communication between the user, the agents, the scripts and a hook. The system drawn in both is the Chief of Staff Agent, an example built on the Claude Agent SDK.